A quality assurance manager at a payments firm is told that, with AI now writing much of the code, her review steps might be dropped. She needs to explain why people should stay involved.

Anthropic's 2026 Agentic Coding Trends Report argues that the AI transformation of software development is "fundamentally collaborative." AI serves as a constant collaborator, it says, but using it effectively requires thoughtful set-up and prompting, active supervision, validation, and human judgment, especially for high-stakes work. The argument rests on research from Anthropic's Societal Impacts team: developers used AI in roughly 60% of their work but reported being able to "fully delegate" only 0-20% of tasks.

She can map the report's requirements onto her process: careful instructions before the work, supervision while it runs, and validation and human judgment on the results.